A genealogy site keeps family-tree research sessions going for months, and its operators raised several ceilings after upgrading. Now they're returning self-hosted Claude Managed Agents to the old release, whose configuration files predate those changes.

A session that has outgrown the old release's limits ends permanently at its next turn, so the limits must be carried into the old files.

**Server memory.** Repeat whatever memory limit the server has now. On Kubernetes it goes in `server.resources.limits.memory`. With Docker Compose it goes on the server's service in the old `docker-compose.yml`.

**Session size.** Copy the value of `limits.max_event_read_bytes` or `limits.max_model_request_bytes` if either was raised.

The session-size step has an exception: 0.16.x and earlier don't start with either setting, so skip it when returning to those releases.